After a merger, one analyst reports on two engineering groups that build utility-billing software. The first group uses the Claude API directly, and the second uses Claude Platform on AWS. She hopes a single nightly script can collect coding-assistant usage for both.

The script will cover only the first group. The Claude Code Analytics API, which returns daily aggregated Claude Code metrics from `/v1/organizations/usage_report/claude_code`, is available on the Claude API. For that group she authenticates with Admin API credentials, such as a Console Admin API key, and passes the date in `starting_at`.

Organizations using Claude Platform on AWS follow a different route: they view Claude Code usage on the **Usage** page in the Claude Console instead. The second group's figures come from that page.